Investigating a problem with Claude in Microsoft Foundry, or seeing how usage has trended, depends on having a record of past activity. Azure supplies the logging services for this, and Azure Log Analytics can query the request/response logs. As for how far back the record should reach, Anthropic advises logging on a rolling basis of no less than 30 days.